Security and billing settings for Claude on Microsoft Foundry are kept apart from the models that answer API requests. The settings belong to the outer container, and the callable model instances live inside it. Because of this arrangement, you set up the container first and only afterward create the model instances, of which there can be one or more. Microsoft Foundry calls the container a resource and calls each model instance a deployment.